# Code review: summarizing Claude Code spend limit activities in Python

This plain Python function summarizes entries from the `data` array that the Compliance API returns at `GET /v1/compliance/activities`.

```python
def describe(a):
    if "spend_limit" in a["type"]:
        return f"Claude Code limit for {a['account_id']}: ${a['new_limit_usd']}"
```

**The match is too wide.** The feed covers two kinds of limit. `workspace_member_spend_limit_created`, `_updated` and `_deleted` concern Claude Code (per-member, with workspace defaults included for create and delete). `workspace_spend_limit_created`, `_updated` and `_deleted` concern workspace-level API spend limits, which this function would mislabel as Claude Code.

**The unit is wrong.** `workspace_member_spend_limit_updated` records a change to a per-member Claude Code limit amount, and its `new_limit_usd` is in USD cents despite the name. A value of 2500 is $25.00. The field is optional and nullable, as are the activity's `account_id`, `spend_limit_id` and `workspace_id`.

**Creation has different fields.** `workspace_member_spend_limit_created` has no `new_limit_usd`. It offers the optional `limit_usd`, `limit_action` (the action taken when the limit is reached) and `workspace_id` (the workspace's tagged ID).

**A null user has meaning.** On the creation activity, `account_id` is the user's tagged ID, and null marks a workspace-wide default.

```python
def describe(a):
    t = a.get("type")
    if t == "workspace_member_spend_limit_created":
        who = a.get("account_id") or "workspace default"
        return (f"Claude Code limit created for {who} in {a.get('workspace_id')}: "
                f"limit_usd={a.get('limit_usd')}, action={a.get('limit_action')}")
    if t == "workspace_member_spend_limit_updated":
        cents = a.get("new_limit_usd")
        amount = "unknown" if cents is None else f"${cents / 100:.2f}"
        return f"Claude Code limit for {a.get('account_id')} is now {amount}"
    return None
```

The revision matches exact type names and reads every optional field with `.get()`.